**How to find out which role you hold in a Claude Enterprise organization**

Someone about to purchase seats on a Claude Enterprise plan may first want to confirm that they are an Owner or Primary Owner, the two built-in roles allowed to do so. The role appears beside the organization's plan type. To see it, the member clicks their own name or initials in the lower left corner.